**Q: Can I limit Cowork's shell commands to just a couple of domains I pick?**

A: Yes, with the **None** option. On an individual plan, go to **Settings > Capabilities**, turn on **Use the internet while making files**, click **Manage** next to **Allowed websites**, set **Which sites to allow** to **None**, and enter your domains under **Add a website**. The Free plan doesn't show **Allowed websites**.

On Team and Enterprise plans, the admin sets **Domain allowlist** to **None** and lists the domains under **Additional allowed domains** in **Organization settings > Capabilities**.

**None** doesn't block everything. Shell commands in a Cowork task on your computer can then reach `anthropic.com` and `claude.com` hosts plus the domains on that list.